A session that cannot publish a design system to Claude now gives the reason, as of Claude Code 2.1.334. Users who run with telemetry turned off can publish too, which the same release enabled. Both behaviors belong to one slash command in Anthropic's agentic coding tool Claude Code, and that command is `/design-sync`.